**Q: The MCP weather server tutorial plugs into Claude for Desktop. So servers I build that way only work with Claude for Desktop, right?**

No. A Model Context Protocol (MCP) server can connect to any MCP client. The "Build an MCP server" tutorial (docs version 2026-07-28) picks Claude for Desktop as the host, meaning the application that the server is connected to, purely for simplicity.

What you build in that tutorial is a simple weather server that exposes two tools, `get_alerts` and `get_forecast`. Tools are functions that the LLM can call with user approval. The same server can be used from other MCP clients, and the MCP documentation also has a separate guide on building your own client.